**I want to pass chart screenshots and a pile of long reports to Claude Fable 5.2 and have it draw a new chart image. Possible? And what size limits will I hit?**

Half of it works. Claude Fable 5.2 takes both text and images as input, so the screenshots and the report text can go in together. Its output is text only, so it won't hand you an image back.

Two limits apply to size. The context window is 1M tokens, and the maximum output is 128K tokens. That 128K figure is the limit on the synchronous Messages API. Plan for responses that fit within 128K tokens even when your input fills much of the window.